**Three drafting skills compared: announcements, conversations and corrections on Tumblr**

The Claude marketplace plugin Tumblr Posts Skills - Automations.app includes three skills that write text for a blog's readers. They differ in what they produce and in the standard that the plugin's listing attaches to each one.

| Skill | What it writes | Standard stated in the listing |
|---|---|---|
| `tumblr-campaign-announcement` | Launch posts, product announcements, creator drops, commercial offers | Tumblr-native writing; offers are clearly disclosed |
| `tumblr-community-conversation` | Community prompts, discussion starters, responses to asks | Useful drafts; the asks are authorized; boundaries are respectful |
| `tumblr-correction-review` | Corrections, clarification posts, community notices | Accurate drafts; transparent attribution, dates and next actions |

Promotion belongs to `tumblr-campaign-announcement`. It handles news of a launch, a product or a creator's drop, and its description calls the writing Tumblr-native. When the post carries a commercial offer, the listing specifies that the offer is clearly disclosed.

Dialogue is the job of `tumblr-community-conversation`. Prompts and discussion starters open an exchange, and replies to asks continue one. The listing limits those replies to authorized Tumblr asks.

Setting the record straight falls to `tumblr-correction-review`. Although its name ends in "review", the listing describes it as a skill that drafts: it writes corrections and clarifications, with attribution, dates and next actions stated transparently.

One pair of outputs is easy to confuse because both mention community. Community prompts come from the conversation skill, whereas community notices come from the correction skill.